A CI job that ran out of memory or filled its disk can look like an ordinary test failure, and it can just as easily look like "runner flakiness". For that reason Anthropic's anthropics/oncall-kit repository advises going past the job summary and reading the whole log of one job that died. The advice appears in the kit's fictional runner-infra triage reference as the check titled "Read one dead job honestly".